**Linked billing: customer-side limits apply, yours don't**

For a Claude API request that Linked billing charges to a customer, two customer-side controls are in force: the monthly spend cap that the customer set for your app, and their organization's monthly spend limit. Spend limits that you configured for your own organization and its workspaces are not applied. Your usage tier's monthly spend cap is a separate matter, and it does apply. Linked billing is in beta and works through an OAuth app registered with Claude Platform OAuth.